**Why keep `msg_...` IDs on an EFS platform?**

**Q:** Reviewing our request logger. We currently throw away the `msg_...` ID that comes back from the Claude API. Worth keeping now that we offer Enterprise Frontier Safeguards (EFS)?

**A:** Keep it, and pair it with the customer. For each response that has a `msg_...` message ID, log that ID together with the user profile ID you sent in the `anthropic-user-profile-id` header. The pairing is the useful part: the log can help you trace Safety Cases and Access Transparency records back to a specific customer. A message ID stored alone doesn't tell you whose request it was, so write both values in the same log entry.